A process engineer repeats the same unit-conversion and sanity-check code in every Model Context Protocol (MCP) server she writes for her plant models. She would prefer that checking to sit between the client and the server, and wants to know who in the MCP community is thinking along those lines.

Two groups are relevant. The MCP Scientific Computing Interest Group has quantities and units in its scope, and it lists the Interceptors WG (Working Group) as a related group. The reason for the link is that interceptors are a potential implementation path for validating correctness and normalizing units between clients and servers. The path is only potential, not a settled design. She can bring her duplicated checks as a use case to #scientific-computing-ig on the MCP Contributors Discord and follow the Interceptors WG alongside it.